**How Zero Trust developed: a timeline**

Anthropic's guide on Zero Trust for AI agents traces the framework from an academic origin to published guidance.

**1994: the concept is formalized.** The guide places the roots of Zero Trust in this year, when Stephen Paul Marsh first formalized the concept in his doctoral thesis at the University of Stirling.

**After high-profile breaches: momentum builds.** By the guide's account, the idea gained real momentum once high-profile breaches exposed the limits of perimeter-based security. Those incidents pushed the industry to rethink its foundational assumptions, and that shift produced concrete guidance.

**2020: NIST publishes an architecture.** NIST released SP 800-207 Zero Trust Architecture.

**2026: the NSA follows.** The National Security Agency (NSA) issued its Zero Trust Implementation Guides, abbreviated ZIGs. Anthropic's guide says that the NIST and NSA frameworks together codify a set of principles that redefine how organizations approach security.

**The resulting framework.** Zero Trust replaces perimeter-based security with a short premise: "trust nothing, verify everything, assume breach has already occurred." Three principles define it. The first is "never trust and always verify," which applies authentication and authorization to every access request. The second is "assume breach," which means designing systems in the expectation that compromise will occur. The third is "least privilege," under which an identity is granted only the minimum access that a specific task requires.